**Troubleshooting: a Claude beta stops taking effect after a move to another platform**

*Symptom.* A request enabled its beta features (experimental capabilities switched on by name) on the Claude API. After a move to a cloud platform, some or all of them no longer apply.

*What can be ruled out.* The names do not need translating. A beta has the same name on every platform that accepts it.

*Check 1: acceptance.* Platforms differ in which betas they accept, so confirm that the target platform takes this one.

*Check 2: repeated headers.* The Claude API reads each `anthropic-beta` header it receives, which makes this valid there:

```http
anthropic-beta: feature1
anthropic-beta: feature2
```

Claude Models on Google Cloud (Google managed) reads a single one of those headers and ignores the remainder. Merge them:

```http
anthropic-beta: feature1,feature2
```

*Check 3: header or body.* Amazon Bedrock has two APIs with different rules. Claude in Amazon Bedrock, on `bedrock-mantle` endpoints, takes the names in the `anthropic-beta` header. The InvokeModel API does not read them from a header. It expects a body array with one name in each element:

```json
"anthropic_beta": ["feature1", "feature2"]
```

Note the underscore in the body field, where the header name has a hyphen.

*Platforms that use the header.* Claude Platform on AWS, Claude in Microsoft Foundry, and both the Anthropic managed and Google managed versions of Claude Models on Google Cloud take names in `anthropic-beta`. Send several betas to them as one comma-separated header.